A comic-book shop chain grades trade-ins with an agent. A poller on the host already claims each job and starts a container, yet the draft container code begins polling the queue again. One image is TypeScript and another is Go.

Inside a per-session sandbox on self-hosted Claude Managed Agents (beta), the right call services the single work item (queued job) that was already claimed, without polling. In TypeScript:

```typescript
new EnvironmentWorker({ client, workdir: "/workspace", signal: controller.signal }).handleItem()
```

In Go:

```go
environments.NewEnvironmentWorker(client, environments.EnvironmentWorkerOptions{Workdir: "/workspace"}).HandleItem(ctx, environments.HandleItemOptions{})
```

The options stay empty because IDs fall back to `ANTHROPIC_WORK_ID`, `ANTHROPIC_ENVIRONMENT_ID` and `ANTHROPIC_SESSION_ID`, and the per-session secret to `ANTHROPIC_WORK_SECRET`. For graceful stops, `controller` is aborted from `process.once` handlers for SIGTERM and SIGINT, and Go's `ctx` comes from `signal.NotifyContext(ctx, os.Interrupt, syscall.SIGTERM)`.